A cost estimate based on the few status lines visible in a Claude stream would miss what is billed, because the customer pays for all of the thinking tokens. A budget for reasoning should count the complete thinking, however brief the displayed text is. This applies to thinking titles, the beta Claude Messages API feature selected with `display: "titles"`.